Many of the Celigo connector's tools for Claude list resources, and their names begin with `list_`. Among those shown in its Claude marketplace listing are `list_connections`, `list_apis`, `list_exports`, `list_environments`, `list_file_definitions`, `list_ai_agents`, `list_guardrails` and `list_audit_log_entries`. The part of each name after the prefix says which kind of Celigo resource the tool lists.